**Skipping the second storage field during setup**

An admin who turns on the Enterprise Frontier Safeguards beta for a Claude Platform workspace may fill in only the required storage field and move on. That is allowed, but delivery of Safety Cases then depends on whether the organization has access to the Safety Cases API. Without that access, the team gets none. To have Safety Cases copied into your own bucket, replace **Not copied to your storage** with the bucket under **Safety Case and Transcript storage**, which you can change after setup.